An engineering manager notices that her team writes far more code than it did a year ago, while the people approving changes now glance at them for a minute and move on. She wonders whether other companies face the same squeeze. Anthropic described this problem when it announced Code Review for Claude Code on March 9, 2026. It said code output per Anthropic engineer had grown 200% in the previous year, which made code review a bottleneck. Customers, it said, reported the same thing every week: developers were stretched thin, and many pull requests (PRs) got skims rather than deep reads. Anthropic built Code Review because it wanted a reviewer it could trust on every PR, and the result runs deep, multi-agent reviews.